The Data Engineering plugin, available in the Claude plugin marketplace, offers dedicated upgrade assistance for Apache Airflow. The help covers migrating pipelines from Airflow 2.x to Airflow 3.x. It sits alongside the plugin's other Airflow features, which include guided DAG authoring and dbt integration through Astronomer Cosmos.